Moving an app off a deprecated ORM, or building everything that `docs/spec.md` describes, is more than a single session holds. Such a job benefits from being divided among threads, from early decisions (the ones you ask Claude to remember) carrying forward to later cloud threads, and from one conversation that absorbs spec changes and newly found bugs. A project in Claude Code Projects, the public beta on Pro, Max, Ultra, Team, and Enterprise plans, works this way.